**Q: I want my catch block to tell different failures apart in the TypeScript Agent SDK. Which error classes can I match on?**

There is just one. The TypeScript Agent SDK (`@anthropic-ai/claude-agent-sdk`) has a single error class in its typed API, `AbortError`, which is the custom error for abort operations:

```typescript
class AbortError extends Error {}
```

Other failures work differently. If the Claude Code process exits or fails to launch, for example, the message iteration rejects with an error that carries no SDK class to match on. For those cases, read the error message. The SDK's troubleshooting guide keys these errors by message and gives the cause and fix for each one.